Inside a `bash_code_execution_tool_result` block, a Claude API response delivers the output of code execution. The block comes from the code execution tool, which gives Claude `bash_code_execution` for running shell commands in a sandboxed container on Anthropic's infrastructure. Its `return_code` field is the value to check in order to learn whether the execution succeeded or failed.